The operations team at a publishing house keeps a status dashboard, and Darnell, who maintains it, wants a tile showing whether the company's list of approved network addresses for the Claude API is switched on. Before designing the tile he asks how many states it can take.

The Claude API's beta IP Allowlist reference gives two. The IP allowlist is the organization's list of IP address ranges, and enforcement means whether that list is applied. The type is written as:

```
BetaIPAllowlistEnforcement = BetaIPAllowlistEnforcementEnabled or BetaIPAllowlistEnforcementDisabled
```

So `BetaIPAllowlistEnforcement` is either `BetaIPAllowlistEnforcementEnabled` or `BetaIPAllowlistEnforcementDisabled`, and Darnell's tile needs one display for each. To learn the current state, he calls `GET /v1/organizations/ip_allowlist`, which retrieves the list and whether it is enforced. Replacing the list with `POST /v1/organizations/ip_allowlist` does not turn enforcement on or off.